**Is a filter required to read rate limits from the Admin API?**

No filter is mandatory. A Python script may narrow a Claude Admin API rate limit report with `model` or `group_type`, or leave both out. What it does choose is the report. Narrowing the organization's report to one model looks like `client.beta.organization.rate_limits.list(model="claude-opus-5-6")`. Asking about a particular workspace looks like `client.beta.organization.workspaces.rate_limits.list("wrkspc_...")`, with the workspace ID as the argument. Do not assume that one response holds everything, since these lists are paginated.